# Troubleshooting Claude Opus 5: wordy replies, slow turns, cramped agent runs

These entries concern `output_config.effort`, the Messages API setting for how many tokens Claude Opus 5 spends. The model supports `low`, `medium`, `high` (the default and recommended start), `xhigh`, and `max`.

## Replies stay long after effort is lowered

**Cause.** Effort on Claude Opus 5 adjusts how much the model thinks. Visible response length doesn't reliably follow it.

**Fix.** State the length in the prompt, as in this Python call:

```python
client = anthropic.Anthropic()

response = client.messages.create(
    model="claude-opus-5",
    max_tokens=4096,
    messages=[{"role": "user", "content": "Explain database sharding in three sentences."}],
    output_config={"effort": "medium"},
)
```

## Requests cost more or take longer than expected

**Cause.** The level may be higher than the task needs, perhaps because it was inherited from an earlier model.

**Fix.** Run a new effort sweep on your evals instead of reusing old values. Wherever quality holds, `low` and `medium` are the primary means of reducing token cost and response time on Claude Opus 5, and they can be used liberally.

## A demanding coding task falls short at `high`

**Fix.** Move to `xhigh`, the step for demanding coding and agentic work. Keep `max` for tasks that justify unconstrained token spending. If the request sends `thinking: {"type": "disabled"}`, remove it or switch to `{"type": "adaptive"}`, since either upper level rejects disabled thinking with a 400 error.

## The agent has too little room at `xhigh` or `max`

**Cause.** `max_tokens` is too small for thinking and acting across subagents and tool calls.

**Fix.** Start at 64k tokens and adjust from there. Claude Opus 4.8 takes the same starting value at those two levels.